Sorting support tickets into a fixed set of labels was a job that an assistant prefill, a final assistant turn that the model continues, could constrain on Claude Haiku 4.5 with thinking off. Claude Haiku 5.5 returns a 400 error for that pattern, so the purpose of each prefill decides its replacement in the Messages API. To drop preambles, request a direct answer in the system prompt. To fix an output format, use structured outputs. To classify, as with the tickets, use tools with enum fields.